A preservation event in the Compliance API Activity Feed marks one instance of Anthropic keeping specific records under Anthropic-managed encryption rather than under your customer-managed encryption key (CMEK). Every instance of preservation produces a corresponding event. The event carries a reason code, which conveys the purpose of that preservation. Preservation of this kind is limited to three narrow cases: legally required retention, exigent risk of serious harm, and violations of Section D.4 of the Commercial Terms of Service or equivalent terms in another applicable agreement.